**Q: We're on GitHub Enterprise Cloud with data residency, so our address ends in ghe.com. It isn't github.com, and it isn't a server we host. How do we get Claude Code cloud sessions working?**

Use the same admin setup that Claude Code provides for GitHub Enterprise Server, a feature of Team and Enterprise plans. Ask an Owner of your Claude organization to follow that setup, which begins in the GitHub Enterprise section of **Organization settings > Git providers**. When the form asks for a hostname, the Owner enters your enterprise's own hostname, for example `acme.ghe.com`. That is the route for running Claude Code cloud sessions against GitHub Enterprise Cloud with data residency, even though the setup is named for the self-hosted product.